**Briefing: eSentire's Containment Results over 12 Months**

*Subject.* eSentire is a managed detection and response provider whose Atlas platform runs agentic threat investigations on Claude Opus 4.6. The figures below are those reported in the eSentire customer case study on claude.com.

*Ransomware.* eSentire contained 99.96% of ransomware before any file was encrypted. Industry-wide, only 44% of ransomware attacks are stopped before encryption, so eSentire's rate is more than double the average.

*Speed.* An agentic investigation took 6 minutes on average. For context, the global median attacker dwell time, meaning how long an intruder remains in an environment, is 11 days.

*Escalated incidents.* Across 12 months of production, nearly 10,000 incidents were escalated at more than 1,400 customers. They ended as follows:

| Share | Outcome |
|---|---|
| 31% | Blocked before execution |
| 18% | Attempted attacks that failed |
| 36% | Identity compromises detected and remediated before attackers accessed business data |
| 14% | Device compromises where the security operations center (SOC) detected activity, isolated the host, and drove remediation |

Identity compromises formed the largest group, and device compromises the smallest.

*Attacker progress.* Across nearly two million protected endpoints, attackers achieved lateral movement, a jump to a second device, in fewer than 0.5% of incidents. Ransomware encrypted files in less than 0.04%. Every one of those cases was detected. The case study states that the question was never whether the attack was found but how fast it could be stopped.